Kiln firings last all night, and a pottery studio's assistant now makes its tool calls asynchronous. Right after the developer added Anthropic's wait tool, requests began returning a 400 error. The team's house rule is that every tool definition turns on input enforcement, and the new entry obeyed it.

That rule has to bend. The wait tool (`wait_20261101`), a client tool that is part of async tools on the Claude API, accepts exactly one of the optional tool definition properties, `cache_control`, which sets a prompt-cache breakpoint:

```json
"cache_control": { "type": "ephemeral" }
```

The API answers with a 400 error if the wait tool carries any of the other five: `strict`, `defer_loading`, `allowed_callers`, `input_examples` or `eager_input_streaming`. Removing `strict` from that one entry clears the error, and the studio's custom kiln tools can keep it.